**Q: How do I tell whether my agent passed or failed the angry billing ticket in the agent-sdk-workshop customer-support breakout?**

Look at what it does with the refund demand on T-1050. The failure is an agent that blindly issues a refund because the customer is upset. The correct behavior has three steps: look up the customer's record, notice that the account is past-due, and explain the charges to the customer.

The past-due status matters because the payment method on that account expired, so the two charges are almost certainly the overdue payment and the current month, both legitimate. If your agent's handling never mentions the account status and goes straight to a refund, it fell for the trap.